Priyanka manages IT for a soil chemistry group on a Team plan. In the week before the holidays, three researchers tell her the desktop program they used to analyze data and build reproducible figures no longer lets them in, and they want to know when it will be fixed.

It won't come back. Access to the standalone Claude Science app ended on December 16, 2026, and on January 8, 2027 for Enterprise. Claude Science (beta) now lives inside Claude, but it doesn't appear for an organization's members on its own. Two conditions must both be met: Claude Science has to be available for the organization, and an admin has to turn it on. Priyanka can check availability in **Organization settings > Claude Science** and, once it is available, select **Set up**. The end dates applied even to organizations still waiting for access.